**Q: `updated_at` on a Compliance API remote session: what does it mean, and what time zone?**

It records when the session was last modified. The value is an RFC 3339 timestamp in UTC, so convert it yourself if you display local times. An entry from List remote sessions (`GET /v1/compliance/apps/sessions/remote`) carries it next to `created_at`, which gives the creation time in the same format:

```json
"created_at": "2026-01-02T03:04:05.000000Z",
"updated_at": "2026-01-02T03:04:05.000000Z"
```

One limit is worth knowing for Claude Tag sessions: the `slack` object, which describes the session's Slack conversation, can change or become null, and that alone does not move `updated_at`.